**How to set up Voyage AI embeddings in Python**

Anthropic does not offer its own embedding model, so a Claude application that needs text embeddings (numerical representations of text for measuring semantic similarity) uses an outside provider. Voyage AI by MongoDB is one such provider. These steps take you from no account to a working Python client.

1. Sign up for a MongoDB Atlas account, or log in to an existing one.
2. Open your Atlas project and choose **AI Model APIs** in the navigation bar.
3. Click **Create model API key**, give the key a name, and click **Create**.
4. Export the key in your shell for convenience:

```bash
export VOYAGE_API_KEY="<your model API key>"
```

5. Install the official Python package. A model API key from Atlas needs `voyageai` 0.3.7 or later.

```bash
pip install -U voyageai
```

6. Create a client and embed some text:

```python
import voyageai

vo = voyageai.Client()

texts = ["Sample text 1", "Sample text 2"]
result = vo.embed(texts, model="voyage-4", input_type="document")
print(result.embeddings[0])
print(result.embeddings[1])
```

The call to `voyageai.Client()` takes no arguments here because the client finds the key in `VOYAGE_API_KEY` by itself. If you would rather supply the key in code, write `voyageai.Client(api_key="<your model API key>")`.

The first argument to `embed()` is a list of strings. Two strings go in, so `result.embeddings` holds two vectors. With `voyage-4` at its default dimension, each of those vectors is made up of 1024 floating-point numbers.